**Q: With hourly rows per member I expect thousands of results from the Claude for Government Analytics API. Can I set the limit to 5000, or pass page=2?**

Neither fits how the Analytics API (beta) pages its results. `limit` sets the rows per page, from 1 to 1000, and the default is already 1000. `page` isn't a page number: it takes the `next_page` value from the page before.

Besides the `data` array of rows, a response has `has_more`, `next_page`, and `data_refreshed_at` (the time the figures run up to). While `has_more` shows that rows remain, pass `next_page` as `page`. A response with nothing more to read ends like this:

```json
"has_more": false,
"next_page": null,
"data_refreshed_at": "2026-11-07T04:00:00Z"
```